**Turning a Claude Code side answer into real work**

Sometimes a side answer shows that something needs investigating, but side questions have no tools and the terminal overlay accepts no follow-up reply. Claude Code gives two ways forward. Another `/btw` question keeps the thread going without tools. For tool access, a forked subagent can take over in the background with the parent conversation, the question and its answer, while you stay where you are and find it in the panel under the prompt. That fork starts with the `f` key in the `/btw` overlay, and it is available only in local sessions.